Assure, DXC Technology's orchestration platform for insurance, has four layers, as described in Anthropic's case study. Document intelligence reads and structures incoming material. Workflow orchestration moves decisions to the right people. Smart apps are purpose-built agents for single jobs. The fourth layer, compliance, is built for an industry that spans more than 200 countries and territories.